**Q: Claude API, Claude Fable 5.1. Stale thinking block after a history change. Can I force a hard failure? Or have it discarded?**

Both are available through `thinking.block_binding.prefix_mismatch_behavior`. It governs thinking blocks that fail the prefix check, which is the API's test that the system prompt, tool list, and earlier messages preceding a block haven't changed.

- `"error"`: the API rejects the request with a 400 error.
- `"drop_block"`: the API drops the invalid blocks.

The setting is in beta and works only with the `thinking-binding-controls-2026-08-01` beta header. In the Python SDK, betas are passed to `client.beta.messages.create` as `betas=["thinking-binding-controls-2026-08-01"]`. Pick `"error"` for the hard failure you asked about, or `"drop_block"` to have the stale blocks discarded.